Knowing which file to edit saves time when adapting the Claude Code reference dev container in `anthropics/claude-code`. To change the base image, add a development tool, or alter how Claude Code gets installed, open the `Dockerfile`. For a different volume mount, a change to the `runArgs` capabilities, another VS Code extension, or an environment variable under `containerEnv`, the place to look is `devcontainer.json`. Both files sit in the repository's `.devcontainer` directory.